A federation rule is the Workload Identity Federation (WIF) resource on Claude Platform whose ID starts with `fdrl_`. It connects two other resources: a federation issuer (`fdis_...`), which is an OIDC identity provider registered with the organization, and a service account (`svac_...`), which is a non-human identity. Each rule carries match conditions and a target. When a JWT from the rule's issuer satisfies those conditions, it can mint a token that acts as the target.